"Our inventory is fine," says the infrastructure team. A security architect at a media company doubts it and wants a quick test using real data.

Anthropic's Michael Moore supplies one as the first step toward an evergreen estate map, a complete and current map of assets, in "Seven security projects for defenders to start now" (December 2026). Pick 10 hosts, services, or cloud accounts from last week's alerts and look each one up in the asset inventory. Then count how many are listed, how many have a current owner, how many describe the asset's function, and how many show what they connect to.

Moore notes that many inventories are incomplete, out of date, or not easily accessible by an agent. That costs time in an attack, when responders must work out what a compromised system is and what it can reach before acting.